An equity analyst at a small fund has been burned before: a ready-made ratio from a data vendor disagreed with her own spreadsheet, and she could not tell how the vendor had arrived at it. She wants an AI assistant to hand her figures whose origin is clear. Finance Toolkit, a plugin listed in the Claude marketplace, addresses this concern. Its listing says that it gives AI assistants access to 200+ financial metrics "calculated transparently from raw financial statements, not pulled from third-party endpoints." An endpoint here is an outside service's address that returns a finished number. By the listing's account, the plugin computes the metrics from the statements themselves. To start, she opens the Finance Toolkit page in the Claude marketplace and selects "Add to Claude."